A multi-agent design depends on a model that can send out several subagents (agents that receive delegated work) in parallel, keep them going, and stay in contact over time. Claude Fable 5 handles the dispatching and sustaining significantly more dependably than Claude Opus 4.8 does. Continuing exchanges with peer agents and with subagents that run for a long time are likewise managed reliably by Claude Fable 5.